Three hundred requests per minute is the ceiling that an organization meets when its code starts many sessions in a short time on Claude Managed Agents, which is in beta. The same figure governs calls that set up agents or environments. An application that tried to open 400 new sessions within one minute would exceed it. This number is the rate limit for Managed Agents create endpoints.